Graceful degradation, which in the Model Context Protocol (MCP) means how a party handles a peer that lacks an extension, is illustrated in SEP-2133 (the extensions proposal created 2025-01-21) with two servers. The first offers UI-enhanced tools and should still return meaningful text content to clients that do not support the UI extension. The second requires a specific authentication extension and MAY reject connections from clients that do not support it.